# Pairing session: a Go engineer meets Claude Managed Agents

*Priya has used the Managed Agents beta from Python. Tomas is adding it to a Go backend.*

**Tomas:** I typed `Create` on the sessions resource and the compiler refused it.

**Priya:** Go has its own vocabulary under `client.Beta.*`. What I call `create` is `New` for you, so starting a session is `client.Beta.Sessions.New`. My `retrieve` is your `Get`, as in `client.Beta.Agents.Get`.

**Tomas:** Are there other renames?

**Priya:** Watch for `stream`, which is `StreamEvents` in Go and not `Stream`. The credentials method `mcp_oauth_validate` is written `McpOauthValidate`. Verbs such as `Update`, `List`, `Delete` and `Archive` are just capitalized.

**Tomas:** Our log filter masks the `x-api-key` header. Does that cover the key?

**Priya:** Check which `anthropic-version` your SDK release sends. Releases that send `2026-10-21` authenticate with `Authorization: Bearer <key>`, so the key would be in a header your filter ignores. The endpoints still accept `x-api-key`, which my hand-written requests use. Mask both headers.

**Tomas:** Your Python service also calls something named `environments.work`. Do I need it?

**Priya:** It matters only for self-hosted environments. The resource is called Environment Work, and in Python and TypeScript its client methods are `client.beta.environments.work.poller`, `stats` and `stop`. There is also a self-hosted worker class, `EnvironmentWorker`, which I import from `anthropic.lib.environments` and which Go provides in `anthropic-sdk-go/v2/lib/environments`.

**Tomas:** My service only manages the environment records.

**Priya:** Then `Environments.New`, `Get`, `Update`, `List`, `Delete` and `Archive` are the methods you'll use.